**Five advisor tasks and the Wealthbox skill for each**

Five advisor tasks in Wealthbox CRM each map to a named skill. Meeting briefings come from `prepare-client-meeting`, and verified onboarding data comes from `orchestrate-onboarding-data`. Client requests are tracked through `manage-client-service-request`. Finding who an external change is likely to affect is the job of `identify-clients-affected-by-change`, while recommendation records are produced by `document-recommendation-suitability`. These five skills are what the Wealthbox plugin for Claude includes.